**Fetching DeFi positions when a TRES query times out**

If asking TRES Finance for positions through `internalAccount` times out, the positions can be fetched in smaller pieces, per wallet, platform and application. The query for this is `getStatelessWalletsPositions`, and it comes with one trap: leaving out the `application` parameter makes it return empty. This workaround is what Claude is told to do by tres-asset-balance-validation, the TRES Finance plugin skill for Claude Code that validates balances against DeBank.